# Troubleshooting: previews, attachments and the Changes pane are off in a Claude Desktop SSH session

**Symptom.** In a Claude Desktop SSH remote session, where Claude Code runs on a host reached over SSH, the app shows a notice like "Image and document previews, file attachments, the Changes pane, and your computer's plugins are off." File downloads are limited as well. Text files up to 1 MiB still come through, while for anything else the option is absent or reports `Couldn't download <name>`.

**Cause.** The session can't use SFTP, the SSH file transfer service, on this host. Those four features and most downloads depend on it.

**Fix.** Read the second sentence of the notice and find the matching row.

| The notice says | What to do |
| - | - |
| "turn on SFTP" | Enable `Subsystem sftp` in the server's `sshd_config`, then reload the SSH server. |
| "see why SFTP doesn't start" | Open a terminal on the device and run `sftp` against the same host. Correct whatever stops it on the host. |
| "let SFTP reach your home folder" | Configure the SSH server so that SFTP and the login shell see the home directory at the same path. |
| "refused the second sign-in" | The host rejected the sign-in for file transfer, for instance because the user typed the same one-time code twice. If it happens every time, switch to a sign-in method without a prompt, such as a key held by the SSH agent. |

**Finish.** After the fix, have the user quit and reopen Claude Desktop and then start a new session.